**Migrating transport wiring from SDK v1 to v2**

Serving an MCP (Model Context Protocol) server over HTTP in TypeScript SDK v1 meant a `StreamableHTTPServerTransport` per request plus `express.json()`. In v2, according to the SDK v2 guide in Anthropic's mcp-builder skill, that job belongs to `createMcpHandler(createServer)` + `createMcpExpressApp()` + `toNodeHandler()`, with `createServer` being the function that builds the server. Connecting over stdio in v1 took `new StdioServerTransport()` followed by `server.connect(transport)`. The `StdioServerTransport` class remains usable in v2 when imported from `@modelcontextprotocol/server/stdio`, but the listed replacement is a single call:

```typescript
serveStdio(createServer);
```